Message Batches on the Claude API take one `anthropic-user-profile-id` header for the batch, and that header applies to every request inside it. The header holds a user profile ID, the `uprof_` value that attributes traffic to a single end customer. For that reason, a batch should contain requests from only one end customer. If you have work for three end customers, submit three batches, each with its own customer's ID.